A Ruby developer who wants to upload, download or manage files on Claude Platform doesn't have to opt in to a beta. File handling has left beta status, and the Anthropic Ruby SDK, from version 1.64.0 onward, reaches it without any beta header. The feature is called the Claude Files API, and the Ruby object that exposes it is `client.files`, which holds methods such as `upload` and `download`.